# Nano Banana 2 in the QuickDesign Skill

QuickDesign is a command-line tool for generating AI images and videos. Its `quickdesign` plugin, in the GitHub repository anthropics/claude-plugins-community, includes a skill with a model page named `nano-banana-2.md`. That page covers Nano Banana 2 and identifies it as Gemini 2.5 Flash Image. The slug is `nano-banana-2`, the category is `image_edit`, the provider is fal or kie, and the status is primary.

The skill makes Nano Banana 2 its default for image edits, multi-reference product composition, angle changes and state changes. It calls the model fast and cheap, at about 12 credits per 2K edit.

Several jobs are named as good fits. One is an avatar holding or wearing a product whose detail must be pixel-faithful, built from three references: the avatar, the product's side and the product's top. Another is a change of angle or state, such as an empty mouth where the original was full, or glasses taken off. The list also covers products on a white background, lifestyle composites and images styled to a brand kit.

Multi-reference work relies on the repeatable `--reference-image` flag, which is well supported up to about 5 images. Nano Banana 2 labels them `@Image1`, `@Image2` and onward in the order they are submitted.

The skill also describes Nano Banana 2 as the canonical pre-stage for any UGC (user-generated content) video that needs a custom first-frame composition. The frame is composed as a still image and then passed to Seedance R2V, a reference-to-video model. The reasoning is cost: by the skill's figures, the edit runs about 12 credits while Seedance runs about 250–500, and a wrong first frame chained into R2V wastes 50× the cost.